A service written in Rust that needs to read or change Claude Enterprise members' spending caps starts from `client.beta().organization().spend_limits()`. The same service in PHP would begin at `$client->beta->organization->spendLimits`, and in Java at `client.beta().organization().spendLimits()`. All three paths pass through the beta organization namespace of their SDK and lead to the endpoints of the Spend Limits API.